**Q: I've automated uploads of several custom skills to the Claude API. Is there a tidy way to spot name clashes up front instead of catching errors after each upload?**

Yes: list first, then compare. Custom skills cannot have duplicate display titles, so the Claude Cookbook custom Skills tutorial published October 15, 2025 fetches the existing skills, checks each `display_name` against the titles about to be created, and collects matches for optional deletion. In the Anthropic Python SDK:

```python
skill_titles_to_create = [
    "Financial Ratio Analyzer",
    "Corporate Brand Guidelines",
    "Financial Modeling Suite",
]

conflicting_skills = []
for skill in client.skills.list(source="custom").data:
    if skill.display_name in skill_titles_to_create:
        conflicting_skills.append(skill)

# Optional cleanup:
# for skill in conflicting_skills:
#     client.skills.delete(skill.id)
```

The deletion step is left commented out so that you can review the matches first. Deleting a skill also deletes all of its versions.